**I'm building a tool activity log in Go. How do I tell built-in tool calls from MCP calls in Managed Agents, and see how permissions were applied?**

Look at the event type. In the Claude Managed Agents beta, a call to a prebuilt agent tool, such as bash or a file operation, is `agent.tool_use`, and its output is `agent.tool_result`. A call to an MCP server tool is `agent.mcp_tool_use`, paired with `agent.mcp_tool_result`.

Both call events show how the call was evaluated. Each carries `evaluated_permission`, which the Go and C# SDKs spell `EvaluatedPermission` and the Java and PHP SDKs spell `evaluatedPermission`. They usually include `evaluation` too (`Evaluation` in Go and C#). Since that second field is only usually present, your logger should cope with its absence.